# Decision guide: who chooses the next MCP Lead Maintainer?

The Model Context Protocol (MCP) project set formal rules for leadership transitions in SEP-2085, created on 2025-12-05 and now Final. That proposal added two sections to the MCP Governance document, Succession and Amendment. The questions below identify which rule applies, as accepted in SEP-2085; a Final SEP does not show later changes. Lead Maintainer and Core Maintainer are two roles in MCP governance.

**Is someone leaving, or is a rule being changed?**
A Lead Maintainer leaving the role for any reason falls under Succession. A change to the governance structure itself falls under Amendment, which is a separate procedure for proposal and approval.

**Has the succession process started?**
- If the departing Lead Maintainer gives written notice, the process begins with that notice.
- If the person cannot give notice, it begins when the remaining Lead Maintainer(s) or the Core Maintainers determine that the person is unable to continue serving.

**How many Lead Maintainers are left?**

| Remaining Lead Maintainers | Who appoints the successor | How the project is governed meanwhile |
| - | - | - |
| One | That Lead Maintainer | That Lead Maintainer continues to govern |
| More than one | The remaining Lead Maintainers, by majority vote | They continue to govern |
| None | The Core Maintainers, by majority vote, within 30 days | By two-thirds vote of the Core Maintainers |

The 30-day deadline and the two-thirds interim rule belong to the last row, where every Lead Maintainer has gone. In the first two rows, the remaining leadership carries on without disruption until the appointment is made.